**Two review comments on a food-truck scheduler's export code**

A developer submits Python SDK code that collects route sheets from a self-hosted Claude Managed Agents server, where the Files API is in preview. It loops over the session's file list, downloads every entry and saves each one under `file.filename`. The reviewer raises two problems.

First, the list also includes the client's own uploads, such as the permit map sent earlier. A client can't download an upload, so the loop should test `file.downloadable`. Second, file names can repeat, so two route sheets with one name would collide on disk. Saving under `file.id` avoids that.

```python
betas = ["managed-agents-2026-04-01", "self-hosted-files-2026-12-09"]

for file in client.beta.files.list(scope_id=session_id, betas=betas):
    if file.downloadable:
        with client.beta.files.with_streaming_response.download(
            file.id, betas=betas
        ) as content:
            content.stream_to_file(file.id)
```

The app can still show `file.filename` to drivers as a label.